**Q: When a Managed Agents `session.updated` event includes `agent`, should I merge it into my cached config as a patch? And what does `budget: null` mean?**

Replace, don't merge. In the beta Managed Agents API, `agent` appears on `session.updated` only when the update changed the agent (its tools or mcp_servers). When present, it is the full materialised snapshot of the session's effective agent configuration, not a diff.

For `budget`, distinguish three cases. If the field is missing, the update didn't change the budget. If it holds a value, that is the new budget, set or replaced. If it is null, the update removed the budget. Code that treats missing and null as the same thing will misread these events.